Users of a garden-layout planner sometimes get impatient while the agent asks a second model for guidance. The developer wants a "skip it and keep going" link that doesn't lose the half-finished plan.

In Claude Managed Agents (beta), that second model is the advisor, and each consultation runs in its own platform-spawned thread named `anthropic.advisor`. To abandon only the consultation, send `user.interrupt` with that thread's ID. In Python:

```python
client.beta.sessions.events.send(session.id, events=[
    {"type": "user.interrupt", "session_thread_id": advisor_thread_id},
])
```

The agent's turn does not fail. The agent receives a generic notice and carries on. The same holds when a consultation fails by itself, so the planner needs no logic to restart the turn after an advisor error. The `session_thread_id` matters: an interrupt without it halts every thread in the session, the primary included.